A team lead reviews a pull request that adds a share button to a Zoom app. She wants a short checklist for the startup code.

The zoom-apps-sdk skill in the partner-built Zoom plugin (in Anthropic's knowledge-work-plugins repository) gives four rules for initializing the Zoom Apps SDK through `config()`, the call that declares an app's capabilities, meaning the APIs it will use. First, `config()` must be called before any other SDK method. Second, only capabilities listed in `config()` are available. Third, capabilities must match the OAuth scopes in Zoom Marketplace. Fourth, the `unsupportedApis` field of the response should be checked for graceful degradation, since it lists APIs the client version lacks.

For this pull request she confirms that `shareApp` is called after `config()`, appears in `capabilities`, has its `zoomapp:inmeeting` scope enabled, and is looked for in `unsupportedApis`.